# How to claim a prewarmed spare in the TypeScript Agent SDK

`prewarm()` starts a Claude Code process before your application knows which session it will serve. That waiting process is called a spare, and binding it to a session is called a claim. The function is alpha and requires TypeScript Agent SDK v0.3.282 or later. It fits applications that boot before the user picks a folder.

1. On boot, await `prewarm()` and keep the spare it resolves to.
2. Once the user starts a session, call `spare.claim()` with the prompt and the folder as `cwd`.
3. Attach a handler to the `spare.claimed` promise so that you learn about a failed claim.
4. Read messages from the claimed query with `for await`, inside `try`/`catch`.

```typescript
import { prewarm } from "@anthropic-ai/claude-agent-sdk";

// Step 1: at boot
const spare = await prewarm({ options: { maxTurns: 3 } });

// Step 2: the folder is now known
const claimedQuery = spare.claim({
  prompt: "What files are here?",
  options: { cwd: "/path/to/project" },
});

// Step 3
spare.claimed.catch((error: Error) => {
  console.error("Claim failed:", error.message);
});

// Step 4
try {
  for await (const message of claimedQuery) {
    console.log(message);
  }
} catch (error) {
  console.error(`Session ended with an error: ${error}`);
}
```

In step 3, look at how the error message begins. Any message that does not start with "option_not_applied" means the prompt never ran, and the remedy is to start that session with `query()`, the SDK's ordinary entry point.

Step 4 needs its own error handling even though step 3 exists. When a claim is refused, the claimed query first yields the error result as a message and then throws, so an unguarded loop lets the exception escape.